**What's the minimum I have to send to create an org invite through the Claude API?**

Two body parameters are required by Create Invite (`POST /v1/organizations/invites`, in the beta organization API): `email`, a string in email format for the person you're inviting, and `role`, the role they will receive. A third parameter, `rbac_group_ids`, is an optional array of RBAC group IDs to assign on acceptance; a non-empty array works only for a Claude Enterprise organization with RBAC groups and a key carrying the `write:rbac_groups` scope. The `anthropic-version` header is optional. A minimal body looks like this:

```json
{
  "email": "user@example.com",
  "role": "user"
}
```

Which `role` values are accepted depends on the organization type.